**Q: What does the sample interview lineup look like in the job-post-builder skill? Who talks to the candidate, and about what?**

The job-post-builder skill in Anthropic's small-business plugin illustrates its Interview Stage Map, the table that assigns interviewers and competencies to stages, with a four-stage example:

| Stage | Interviewer(s) | Competencies Assessed |
|---|---|---|
| Phone screen | Recruiter | Communication, baseline fit |
| Hiring manager interview | HM | Role-specific scope, leadership |
| Peer interview | Team member | Collaboration, working style |
| Skills/case interview | Senior IC | Technical depth, problem-solving |

HM stands for the hiring manager. Each stage in the example assesses two areas, and no area is listed under more than one stage.